**Which resource types can a session carry when its environment is self-hosted?**

Only `memory_store`. Claude Managed Agents self-hosted sandboxes (beta) don't accept `file` or `github_repository` session resources, and the API rejects a session that includes either one with a 400 error:

```text
Environment env_... is a self-hosted environment. `resources` are not supported with self-hosted environments.
```

That wording is broader than the rule. It mentions `resources` in general and never names the offending type, so it can look as if memory stores are refused too. They are supported. When you see this error, look through the session's resources for a `file` or `github_repository` entry, because that is what triggered the rejection.